**Q: Quick check: a pull request to anthropic-sdk-ruby should go to `main`, not `next`?**

Yes. Pull requests to Anthropic's Ruby SDK target the default branch, which is `main` on the public repository. The `next` branch belongs to release automation, and the repository's CLAUDE.md guide says not to open PRs against it or push to it, because a commit that lands there outside the release flow breaks the sync. Before asking for review, rebase your branch onto the current default branch. A stale base makes unrelated files show up as "changed" in the pull request.